Claude Tag is Anthropic's way of working with Claude inside Slack, offered in beta on the Team and Enterprise plans. A person tags @Claude into a conversation, and Claude takes on real work with the organization's tools and the shared context surrounding that conversation. It operates under its own identity. Over time it builds context by remembering relevant information from the channels it belongs to, and it can follow up without being prompted again.